Anthropic's Code Modernization Playbook opens by placing IT and engineering organizations "at a crossroads" and lays out three paired choices. The first is whether to maintain legacy systems or upgrade them. The second is whether to keep the lights on or to allocate engineering resources to migrating a codebase to Python or Java. The third is whether to stay with a battle-tested monolith, meaning an application built as one unit, or to decompose it into microservices, which are smaller separate services.